`find-by-id-or-name` is one of three demo tools added to the Model Context Protocol (MCP) `everything` server to demonstrate SEP-2106, a proposal created on 2026-01-06 that has reached Final status. It shows flexible input patterns by accepting either `id` or `name`. SEP-2106 keeps `type: "object"` required on `inputSchema`, the JSON Schema for a tool's arguments, while allowing additional JSON Schema properties such as the compositions `anyOf`, `oneOf` and `allOf`. The tool ships in the npm package `@olaservo/mcp-server-everything-sep834@1.1.0-sep834.1`.